**Q: Opened Claude Code this morning and it greeted me with "Cloud gateway session expired." We sign in through a Claude apps gateway at work. What happened, and what do I do?**

The gateway session saved on your machine either expired and couldn't be renewed, or the Claude apps gateway no longer accepts it, which can happen after the gateway's JWT secret is replaced. The line is:

```text
Cloud gateway session expired — run /login to reconnect.
```

Seeing it when you start `claude` interactively means the session has opened signed out of the gateway. It can also turn up in the middle of a session, when the gateway credential expires and Claude Code can't renew it. Either way, run `/login` in the session and complete the browser sign-in.